**Stopping subagents from running up the cost**

*My Claude Agent SDK agent spawns subagents freely, and `total_cost_usd` climbs faster than I'd like. Can I rein that in?*

Yes. Set the depth, concurrency, and spend limits on the query, which bound how much subagents can add to `total_cost_usd`. The figure climbs because that field, the estimated cost on the result message, counts subagent requests alongside the top-level agent loop. To check the effect of your limits, watch `total_cost_usd` or the per-model breakdown in `modelUsage` (TypeScript) or `model_usage` (Python). The result's `usage` field won't help, because it excludes subagent tokens entirely.